Carlos distributes a script to every host that checks tool calls before Claude Code makes them. He suspects the script sometimes times out, and he wants to know how often, and whether those failures stopped the call.

His script is a `PreToolUse` hook delivered through managed settings. The Claude Code self-hosted runner, which executes cloud sessions in a self-hosted environment (public beta on Team and Enterprise plans), counts hook runs that failed without deciding a tool call in `claude_code_self_hosted_runner_hook_no_verdict_total{tier,reason,call_refused}`. The Prometheus series needs v2.1.345 or later on both the runner and the session's child process.

The `reason` label holds values such as `timed_out`. `tier` is `managed` for hooks from managed settings, and `call_refused` is `true` when the failure blocked the call. Carlos queries:

```
claude_code_self_hosted_runner_hook_no_verdict_total{tier="managed",reason="timed_out",call_refused="true"}
```